A museum volunteer who codes is building a small guide on the Claude Messages API. Some visitors type a plain question, and others attach a photo of an exhibit with their question. She wonders whether these two cases need different kinds of message.

One type covers both. In the Messages API, `MessageContentParam` is either a string or an array of `ContentBlockParam` objects. A typed question can be sent as a plain string, such as `"Who painted this ceiling?"`. A question with a photo uses the array form, because each element of the array is a content block. `ContentBlockParam` is itself a union that includes `TextBlockParam`, `ImageBlockParam`, `DocumentBlockParam` and 13 more types, so a text block and an image block can sit in the same array. Her code that builds or checks message content has to accept both forms, the string and the array.